Priya runs a small design agency and records most of her client calls. By Friday she has a dozen recordings and no time to reread them, and she wonders whether Claude, which she already uses for writing, could work with those calls directly.

Fireflies, a connector listed in the Claude marketplace, covers this. Its listing gives it three jobs on a user's Fireflies meetings: searching them, summarizing them and acting on them. It also lets Claude send Fred, the Fireflies AI assistant, to work across every call rather than one at a time. Priya adds it from the Fireflies listing with the "Add to Claude" button. She can then ask a question about one call, such as "What did we decide about pricing in yesterday's call with Acme?", or have Claude pass a larger job to Fred.